# How to Check Agent Identity and Credentials Against the Foundation Tier

Foundation is the lowest of three capability tiers in Anthropic's guide "Zero Trust for AI Agents". It describes the minimum viable security for smaller deployments or initial implementations. These steps cover its identity and service authentication requirements.

1. **Confirm that Foundation is enough.** The tier might meet an organization's risk tolerance on its own, depending on size and needs, but for most it satisfies only small businesses and teams.

2. **Discount friction-only controls.** Anthropic has raised the Foundation floor because AI-accelerated offense has compressed exploitation timelines. Friction-only controls no longer qualify.

3. **Give each agent instance a unique cryptographic identifier.** The ID must be persistent and backed by cryptographic material. The guide calls unique identifiers alone "a labeling exercise" and now requires a cryptographic root so that forging an identity is actually hard. That root also makes non-repudiation possible, meaning an action can be tied to an identity that cannot credibly disown it.

4. **Track and log the ID.** Follow each agent from creation through retirement, and check that its ID appears in all logs and access requests.

5. **Remove static secrets.** Static API keys and shared service-account passwords are among the first things an attacker using model-assisted code analysis will find. They are no longer a legitimate way for agents to reach databases, APIs and other services, even at Foundation.

6. **Adopt short-lived tokens.** The new baseline is narrowly scoped tokens with a short life, issued by an identity provider.

7. **Note internet exposure.** For any production system reachable from the internet, Anthropic increasingly recommends hardware-backed identity as the target state.